**We run Claude Code through Microsoft Foundry, so I thought it never talked to Anthropic's servers. Why do I still see calls to `api.anthropic.com`?**

WebFetch is a likely cause. With Amazon Bedrock, Google Cloud's Agent Platform, Microsoft Foundry, or a signed-in Claude apps gateway session, Claude Code sends model traffic and authentication to your provider or gateway instead of `api.anthropic.com`, `claude.ai`, or `platform.claude.com`. That redirection doesn't include the WebFetch tool's domain safety check, which still calls `api.anthropic.com`.

You have two options. Keep `api.anthropic.com` reachable so the check can run, or skip the check by setting `skipWebFetchPreflight` to `true` in your Claude Code settings:

```json
{
  "skipWebFetchPreflight": true
}
```